**Platform engineer here. Before we deploy Claude Code org-wide I need to sort out sign-in, our corporate network, our LLM gateway, and containerized dev environments. Which guides apply?**

Each of your four concerns has its own guide among Claude Code's organizational deployment references:

- Sign-in: the Authentication guide
- Corporate network: the Enterprise network configuration guide
- Your gateway: the LLM gateway configuration guide
- Containerized environments: the Development containers guide

They are all linked from the reference list on Claude Academy's "Set up and govern Claude Code" page. That page also has a deployment wizard, which asks a few questions about your environment and produces a tailored Claude Code deployment guide.